**Q: New to this. What do "parent" and "child" organization mean in Claude's centralized management?**

Centralized management, in beta on Claude Enterprise plans, uses a two-level structure. The parent organization stands for your company and its commercial relationship with Anthropic. Company-wide items belong to it, including identity providers, domain verification and, where applicable, the Business Associate Agreement (BAA).

A child organization is one individual Claude organization underneath that parent. It could be a Claude Enterprise organization, a Team plan, or a Claude Platform organization bought directly from Anthropic. Each child has its own users, admins and settings. As an example, a company might have one parent covering a Claude Enterprise organization for its staff and a Claude Platform organization, purchased from Anthropic, for its developers.